**Two routes to a takeover, one set of rules**

A request to the Claude API that enables Resumable Messages (beta, header `resumption-2026-10-08`) can end up with two models writing one assistant turn. Claude refuses partway through, a second model carries on, and a `fallback` block in the content marks the handover. Two routes lead there.

| | Retry with a resumption token | Server-side fallback |
| --- | --- | --- |
| Who switches models | Your application | The API |
| Trigger | `stop_details.resumption` has type `available_on_other_model` | Claude refuses a request that uses server-side fallback |
| Your action | Resend within 5 minutes with `resumption.token`, a `model` that a fallback credit retry allows, and no `fallbacks` | None to make the switch |
| Refusing model's complete blocks | You end `messages` with them | They stay in `content` |

The retry counts as a takeover only when `messages` ends in all of the turn's complete blocks. Without them, the other model starts the turn again.

Once a `fallback` block exists, both routes share these rules:

1. **Visibility depends on position.** Text from the refusing model reaches the new model only when a tool result comes later than that text. The new model begins all remaining text afresh after the `fallback` block.
2. **Unanswered tool calls are inert.** A tool call that has no result and sits ahead of the `fallback` block in the same `assistant` message is skipped by the API. Your code must not execute it.
3. **History goes back verbatim.** Each later request carries every complete block exactly as the API returned it, along with the `resumption-2026-10-08` header.

The beta covers models such as `claude-opus-5-6` and `claude-sonnet-5-6`. It runs on the Claude API, Claude Platform on AWS, Google Cloud, Microsoft Foundry and Amazon Bedrock. Bedrock excludes AWS GovCloud, and `bedrock-runtime` supports InvokeModel only.